Tomasz, a developer on an internal documentation assistant, is puzzled. His bot wrote a long, sensible reply full of practical steps, yet his automated grader failed it.

The recorded end-to-end evaluation in the Claude Cookbook guide "Retrieval augmented generation" (July 2, 2024) shows the same outcome and the reason for it. In that evaluation a judge model checks each generated answer against a reference answer. The judge, Claude 3.5 Sonnet, marked an answer incorrect when it left out key points of the reference, even if it supplied other implementation details that might be useful. One Claude 3 Haiku answer about getting JSON output through tools described general tool usage but omitted using a single tool, setting `tool_choice`, and writing descriptions from the model's perspective. It received `<is_correct>false</is_correct>`. Tomasz should read the judge's `<explanation>` to see which reference points his answer missed.